**We want Claude to reason through messy invoices before answering. Do I have to turn thinking off to get schema-shaped JSON back?**

You can keep thinking on. With JSON outputs on the Claude API, the schema you send in `output_config.format` governs only Claude's direct output, meaning the final response. Three things are exempt from it: thinking, tool calls and tool results. A supported model such as `claude-opus-5-6` can therefore work through an invoice in free-form thinking and then deliver the final answer as JSON that follows your schema. The exemption also means that the response schema does not check the arguments Claude passes to your tools. If tool inputs need validation, use strict tool use (`strict: true` on the tool), the other structured outputs feature.